**Q: How does /math-proof:siege's finalize step present a run whose goal was reached, raised, then missed?**

The math-proof plugin's FINALIZE BRIEF has a rule with two conditions. First, the ledger's newest [GOAL] line is not PROVED, or it is PROVED but not certified by two [AUDIT] lines and its written proof does not survive the verify report and the judge's repairs. Second, the ledger holds, in force, a PROVED [GOAL] line for a different claim. Then that proved goal (the most recent, if several) is stated and proved as the theorem of `proof.md`, not as a lesser result. The raised goal follows as attempted, not as a gap in the main claim. The Status section says which claim is the main one and that the raised goal was not reached.